# How to redeem a Claude gift subscription as a new or free user

A Claude gift subscription is a paid plan, such as Pro or Max, that someone else has bought for you for a set duration. You can claim it in two ways, and both take place on the web, because gifts cannot be redeemed in the Claude mobile app.

**From the gift email or link**

1. Open the email or link that you received.
2. Click "Redeem your gift."
3. Sign in to your Claude account. If you have never used Claude, create a new account at this step.
4. Confirm the redemption.

**With the gift code**

Go to claude.ai/gift/redeem and enter your gift code there.

**What changes afterward**

For someone who has just created an account, or who has been using Claude for free, the upgrade is immediate. The account moves to the gifted plan, and you have full access for as long as the gift lasts. People who already pay for Pro or Max get different results, which depend on their current plan and on the tier of the gift.

**The deadline**

A gift expires 365 days after its purchase date. The count starts on the day the sender bought it, not on the day you first opened the message.

**If an error appears**

Check where you are signed in. The redemption must happen while you are signed in to Claude on the web, so if you started in the mobile app, switch to the web and try again.